`preferredNotifChannel` is a Claude Code setting listed among the accessibility options. Given the value `"terminal_bell"`, it makes Claude Code ring a terminal bell when Claude is waiting on the user. The bell it provides is for sessions outside screen reader mode, the opt-in plain-text interface for screen readers.

```json
{
  "preferredNotifChannel": "terminal_bell"
}
```